**On EKS, must I write the gVisor RuntimeClass by hand before installing Claude Managed Agents sandboxes?**

No. With `platform: eks`, the `cma-sandboxes` Helm chart creates the RuntimeClass for the `runsc` node group, the group where gVisor's `runsc` is installed and registered as a containerd handler. Set `runtimeClass.create` to `false` if you don't want the chart to create it.

`runtimeClass.name` is the RuntimeClass that sandbox pods run under, and it is `gvisor` unless you change it. On a `generic` cluster, you supply a RuntimeClass for gVisor or another sandboxed runtime and put its name in that setting. To see which ones the cluster has, run:

```sh
kubectl get runtimeclass
```